Putting documents into a legal matter, altering them and arranging them from within Claude calls on five tools. For adding there are `add_document` and `request_document_upload`, for changing there is `update_existing_document`, and for organizing there are `move_document` and `create_folder`. The server that supplies them is the LawY MCP server, available through the LawY plugin in the Claude marketplace.